When one Claude Enterprise member needs a spend limit different from the one they inherit, an admin calls `POST /v1/organizations/spend_limits`, and the member is then held to that specific amount. Undoing the exception takes `DELETE /v1/organizations/spend_limits/{spend_limit_id}`, which has two possible outcomes: the inherited limit applies again, or the member becomes unlimited because no inherited limit exists. The Spend Limits API calls this member-specific setting a per-user override.